A log of one successful turn on a Claude Managed Agents stream with live previews (assistant text sent while the model is still generating) always reads the same way. The session goes active, inference begins, a message is announced, fragments of text arrive in any number including none, the whole message is delivered, and inference ends. By event name, that is `session.status_running`, `span.model_request_start`, `event_start`, `event_delta` repeated zero or more times, the buffered `agent.message`, and finally `span.model_request_end`. Turns that fail or get interrupted are not covered by this ordering and may skip the buffered message.